`disableDefaultPlugins` was a managed configuration key that Claude Desktop v1.18286.0 (2026-07-02) removed for third-party (3P) deployments, where it had no effect. That release also stopped adding Anthropic's default plugin marketplace automatically on those deployments. Administrators who wanted plugin marketplaces available to their users were directed to provision them through the `allowedPluginMarketplaces` key, which was in beta.